**I don't have JDK 8 on my laptop. Will `./gradlew test` break in anthropic-sdk-java, and could the Java 8 checks get missed altogether?**

Neither happens. The `anthropic-java-ecosystem-test` module, which verifies that the SDK works for downstream consumers, has a Java 8 check and a Kotlin check that select a JDK 8 through Gradle toolchains. On your own machine they are skipped when no JDK 8 is installed, so `./gradlew test` still works. To run them locally, install any JDK 8; Temurin 8 is one example. CI treats the matter strictly: it always provisions a JDK 8 and fails if it is missing, which means these checks can never be silently skipped there.